"Building with the Claude API", a Claude Academy course, treats both the writing and the testing of prompts. Its prompt engineering techniques include structuring prompts with XML tags, example-based learning and formulating clear directives. For testing, it teaches how to design and execute prompt evaluation workflows that rely on test dataset generation and automated grading systems. A part of the course titled "Prompt engineering techniques" focuses on prompting strategies, evaluation frameworks and systematic testing approaches.